**Where is `RateLimitError` in the Go SDK for the Claude API?**

*I'm porting a service from Python to Go. In Python I caught `anthropic.RateLimitError` and `anthropic.NotFoundError` separately. What are the Go equivalents called?*

There are no per-status equivalents to look for. The Go SDK for the Claude API returns one error type, `*anthropic.Error`, for every non-2xx HTTP response. A 404, a 429 and a 500 all reach your code as that same type. The Python SDK defines a distinct exception class per status code, so the type alone tells you what happened there. In Go the information lives in the value: read the `StatusCode` field of the `*anthropic.Error` to learn which HTTP status the Claude API sent back.